Front-end work on a language school's booking site is nearly finished when Ahmed notices that the call to join a meeting asks for a value he doesn't have, and he has no server that produces it.

The missing value is the signature. The Zoom Meeting SDK for Web requires a signature from an authentication backend, and the Meeting SDK web reference in the Zoom plugin for Claude marks this auth endpoint as required. Zoom offers a sample backend, which is set up like this:

```bash
git clone https://github.com/zoom/meetingsdk-auth-endpoint-sample --depth 1
cd meetingsdk-auth-endpoint-sample
cp .env.example .env
# Edit .env with your SDK credentials
npm install && npm run start
```

Ahmed clones the sample, copies `.env.example` to `.env`, enters his SDK credentials in that file, and starts the service. His page can then get its signature from this endpoint.